# Worked example: making room in a Claude chat with many connectors on

Priya uses the Claude desktop app with connectors turned on for her calendar, her documents, and her issue tracker. Each connector links Claude to one service and supplies tools, which are the actions Claude can take there, such as a calendar search. She knows that turning on more connectors can mean their tools take up more room in a chat.

Halfway through a chat that isn't part of any project, she decides to attach several long files and wants more room for them. She selects **+** in the message box and finds **Tool access** under **Connectors**. (It can also appear under **Plugins > Connectors**.) Two options are listed, **Load tools when needed** and **Tools already loaded**, and she selects the first.

Later she opens **Settings > Capabilities**, which is also available on claude.ai at claude.ai/settings/capabilities. The **Connectors in new chats** menu now reads **Only when a chat needs them**, although she never touched it. Two things explain this:

- **Load tools when needed** is the in-chat name for **Only when a chat needs them**, just as **Tools already loaded** is the in-chat name for **At the start of every chat**.
- A **Tool access** choice applies to its chat, and outside a project it becomes the **Connectors in new chats** setting too.

Making the change inside a project wouldn't have reliably avoided this, because a choice there can also alter the setting. To have new chats use the other option, Priya selects **At the start of every chat** from the menu. People with no preference can leave that menu on its default.